**Has a Claude version bump ever made each completed coding task more expensive?**

Yes, the step from Claude Opus 4.8 to Claude Opus 5 did. Anthropic compared them on its 478-problem SWE-bench Pro subset, with both models at shipped defaults and costs priced the way a customer is billed. Opus 5 solved 12 more points of tasks, and it cost 21% more per solved task. The upgrade bought quality there, not savings. The evidence is two Opus 5 runs from August 4, 2026, set against a single Opus 4.8 run from the August 17 to 19 series. Most upgrades in Anthropic's coding tests did cost less per solved task, but this exception is why you should test an upgrade on your own tasks before switching.